Code with Claude 2026 offered two ways to take part, according to Anthropic's announcement of March 18, 2026. Livestream access and recordings of sessions from the developer conference would be available to all. Attending in person was different, since anyone who wanted a seat had to apply for one.